**Ask freely, see only the catalog**

Shoppers phrase their requests however they want, yet the only results that reach them are items from your catalog. The input to Claude is free-form, while the product controls what comes back, much as a tool might answer only about a customer's own bookings. Claude Platform treats this as limited output. When the product really enforces that boundary, the shopping assistant is a non-promptable offering, even though people type their own words.